**`disabledBuiltinTools` and blocking Web Fetch**

`disabledBuiltinTools` with the entry `"WebFetch"`, combined with an empty `allowedEgressHosts` egress allowlist, blocks all web fetches in Claude Desktop on third-party (3P), in Code sessions as well as the Claude tab:

```json
{
  "allowedEgressHosts": [],
  "disabledBuiltinTools": ["WebFetch"]
}
```

If your organization routes Web Fetch through its own MCP server, that server makes the requests itself, so its fetches have to be stopped too.